A developer at a recipe-planning startup wants each restaurant that uses the app to pay for its own Claude usage. She adds `bill_to: "user_profile"` to `billing_policy`, authenticates as the app's operator service account, and gets a 400 with the code `user_profile_required`.

She is using linked billing, a beta feature of Claude Platform OAuth in which a connection ties a customer's Claude organization to one of the app's user profiles. Her request asked the Claude API to bill a user profile but never named one. The fix is to put the restaurant's user profile ID in the `anthropic-user-profile-id` header.

Requests that send `billing_policy` also need the beta header `user-profiles-billing-2026-10-01`. The profile header isn't required on every request that a customer pays for: one authenticated with the customer's own access token can leave it out.